The initiating-coverage skill, part of the equity-research vertical plugin in Anthropic's financial-services GitHub repository, builds equity research initiation reports through five separate tasks, each with strict prerequisites. Its input rule for Claude reads: "Always verify inputs before starting a task." The skill gives three consequences of running a task without its required inputs: time is wasted on incomplete work, the outputs are low in quality, and the work has to be redone.